A conference organizer is planning an app for a large online event run as a Zoom webinar, and he asks whether it can capture sound and picture from audience members as well as from the speakers on the panel.

The plan should assume speakers only. According to the RTMS troubleshooting guide in the partner-built Zoom plugin of Anthropic's knowledge-work-plugins repository, only panelist audio/video streams are confirmed to be available through Zoom RTMS, the service that streams Zoom media to apps. The reason is that webinar attendees are view-only participants, and their streams may not be available individually. The guide does not rule attendee streams out entirely, but it advises designing the application to work with panelist streams only. His developers should build each feature on panelist audio and video and treat missing attendee streams as expected.